**Hostname matching in `allowedHttpHookUrls`**

`allowedHttpHookUrls` is the Claude Code setting that lists the URL patterns HTTP hooks may target, and it compares hostnames by two rules. Matching is case-insensitive, so letter case in the hostname makes no difference. A trailing dot, which marks a fully qualified domain name, also makes no difference: `hooks.example.com.` is treated the same as `hooks.example.com`, mirroring how DNS treats the two forms.